**We want uploads to our Claude Enterprise plugin to stop going live automatically, without changing what people use today. And can we flip it back later in claude.ai?**

The first part is possible; the second isn't. In the Claude Enterprise Plugins API, send the version that is already served to `POST /v1/organizations/plugins/{plugin_id}` as `served_version_id` (scope `write:plugins`, organization-owned plugins only). That pins the unpinned plugin: members stay on the same version, and later uploads are stored but not served until someone chooses them.

Every successful call to that endpoint pins the plugin, whether you roll back, promote, or repeat the current version. A pinned plugin cannot be unpinned, through the API or in claude.ai, so decide before you send the request.